Intercom's vision for the future of customer support, as set out in the Claude customer case study on the company, was that support teams would become strategic operators. The role had two parts: enhancing AI systems, and focusing on the most complex customer needs. Intercom is a customer service platform whose AI agent, Fin, is powered by Claude and answers customer support queries. The case study framed the strategic operator role as something Intercom envisioned looking ahead.